**Briefing: AI-Firstify in the Claude plugin marketplace**

AI-Firstify is a plugin with its own listing in the Claude plugin marketplace on claude.com, at https://claude.com/marketplace/plugins/ai-firstify. The listing describes it in a single line:

"AI-first project auditor and re-engineer based on the 9 design principles and 7 design patterns from the TechWolf AI-First Bootcamp"

That line makes three claims about the plugin.

*What it works on.* Its subject is a project, and its orientation is described as "AI-first."

*What roles it plays.* Two roles are named, auditor and re-engineer. In ordinary usage, an auditor examines something that already exists, and a re-engineer reworks it. The description assigns both jobs to AI-Firstify.

*What it draws on.* Its basis is material from the TechWolf AI-First Bootcamp, in two sets of different sizes: 9 design principles and 7 design patterns. The description gives the counts and the origin of these sets without naming the individual principles or patterns.

Besides the description, the marketplace entry for AI-Firstify carries a "View source" link for the plugin's source and an install counter, which showed 1,604 installs.